`claude purge`, the Claude Code command that deletes one project's stored state, does not remove images you pasted or attached in that project's sessions. It also skips each session's scratchpad, the per-session directory that Claude uses for temporary files. Both live in Claude Code's temp directory, which the purge leaves alone. The images are handled by the retention sweep, Claude Code's cleanup of old data, which deletes them once they are older than the `cleanupPeriodDays` setting.